**Why does every call stop at 100 rows?**

A data analyst backfilling a warehouse table notices that each request for her organization's Claude activity returns no more than 100 records, which makes the import slow. That number is the default of the `limit` query parameter on the Claude Compliance API endpoint `GET /v1/compliance/activities`.

`limit` sets the maximum number of results in a response. It can be as low as 1 and as high as 5000, and 100 applies when it is left out. For a bulk load she raises it to the ceiling:

```http
GET /v1/compliance/activities?limit=5000
anthropic-version: 2023-06-01
```

Because it is a maximum, a page can contain fewer activities than requested while more remain. Her loop should continue until the response's `has_more` is `false` rather than stopping at the first short page.